**Our workflow jumps between three programs, and one is an obscure industry app. Will Claude's computer use tool handle that as reliably as a simple task?**

Possibly not. Both conditions you describe, a niche application and several applications at once, are cases where computer use reliability might be lower.

Tool selection is a separate known limitation. While generating actions, the model might make a mistake or hallucinate when choosing a tool, or solve the problem through an action you didn't expect. With the `computer_toolset_20260801` toolset, the choices include member tools such as `screenshot`, `left_click`, `type`, and `zoom`.

Write the prompt carefully whenever you request a complex task like this one, and review the actions and logs afterward to confirm what actually happened.